Chat history, shared documents, and a team's connectors and tools can all be searched through by Claude from a channel in a workspace such as Slack. The condition is access: Claude goes through the material that it has been allowed to reach. Teams get this ability with Claude Tag, which is offered on Team and Enterprise accounts.